Tool images in the MCP connector (beta, `mcp-client-2026-11-21`) of the Claude Messages API can be dropped for reasons found in the images themselves. The API may leave out a picture from a Model Context Protocol (MCP) tool if it is animated, if it is very small, or if its format isn't JPEG, PNG, GIF, or WebP. It may also do so when the images are too large or too numerous. These omissions are possible rather than guaranteed, and a `text` block stands in for each missing image.